**Measured effect of time-awareness prompts**

Anthropic's measured effect for telling a Claude model that time matters and showing it the elapsed time is tied to the placement used in that measurement. Placement means where the time information sits in the conversation, for example in a new message or at the end of the newest user message. If an application on the Claude API puts it somewhere other than the measured position, the published figures do not carry over.